`ANTHROPIC_AUTH_TOKEN` is the environment variable from which the Claude SDK's default client reads an access token. In the Claude Admin API, the calls that invite people or that add, change, or remove members are run with an `org:admin` access token supplied through this variable. A Claude Console organization should set `ANTHROPIC_AUTH_TOKEN` and also unset `ANTHROPIC_API_KEY`, since the SDK and the `ant` CLI pick the API key whenever both variables hold a value.

```bash
unset ANTHROPIC_API_KEY
ant auth login --profile admin --admin
export ANTHROPIC_AUTH_TOKEN=$(ant auth print-credentials \
  --profile admin --access-token)
```